**The life of a session resource in five calls**

A resource on a Claude Managed Agents (beta) session can be fetched, changed, listed alongside the others and deleted. It cannot be archived, even though the session itself can. Getting it onto the session in the first place uses a different verb from the `create` that agents and sessions use. The method is `add` in the Python and TypeScript SDKs, and `Sessions.Resources.Add` in Go.

```python
# Python (TypeScript uses the same names)
client.beta.sessions.resources.add
client.beta.sessions.resources.retrieve
client.beta.sessions.resources.update
client.beta.sessions.resources.list
client.beta.sessions.resources.delete
```